Windsurf tackles two fundamental challenges in AI coding, according to Anthropic's case study on the company: speed and codebase understanding. On speed, the study says that Windsurf's infrastructure expertise enables instant interactions. Anshul Ramachandran of Windsurf drew the contrast himself: "Most AI systems make you wait around for results. We made ours fast enough to feel like a real-time collaboration with the developer."